**Service accounts in a Claude Console organization**

A service account is a non-human member of a Claude Console organization, intended for CI jobs and backend services. Like a person, it holds an organization role along with roles in workspaces. Because it is a member in its own right, credentials issued to it don't depend on any employee's account. The Admin API manages service accounts, and the Anthropic Python SDK (`anthropic>=1.1.0`) exposes them as `client.beta.organization.service_accounts`, which requires the `org:admin` OAuth credential.